A 400 error from the Claude API after resuming a server-side tool turn can come from a discarded partial response. One response can begin with the result of a tool call that an earlier response issued, so the history needs both halves, and a missing tool call fails the request. The fix is to keep every response that had `stop_reason: "pause_turn"` in `messages`, including the earlier ones when a turn pauses several times.